`claude-fable-5-2` is the Claude API ID that selects Claude Fable 5.2, a model Anthropic designed for demanding reasoning and for long-horizon agentic work. It is not the suggested first stop. Most workloads should begin on the latest Claude Opus model. The case for Claude Fable 5.2 arises after your evals, the tests you run against your own requirements, have been tried on a Claude Opus model at higher effort and the results still fall short.